# Troubleshooting server-side refusal fallbacks on the Claude API (Python SDK)

Server-side refusal fallbacks are an opt-in beta. When a model such as `claude-fable-5-2` declines a request on policy grounds, the API re-runs that request on a fallback model within the same call. A working request looks like this:

```python
import anthropic

client = anthropic.Anthropic()
response = client.beta.messages.create(
    model="claude-fable-5-2",
    max_tokens=16000,
    betas=["server-side-fallback-2026-07-01"],
    fallbacks=[{"model": "claude-opus-4-8"}],
    messages=[{"role": "user", "content": "..."}],
)
```

**Symptom: the request returns a 400 after you changed the beta value.**
Check the date in the beta name against the form of `fallbacks` you send. The array form shown above works with `server-side-fallback-2026-06-01` or `server-side-fallback-2026-07-01`. The scalar form, `fallbacks: "default"`, needs `server-side-fallback-2026-07-01`. Any other value beginning with `server-side-fallback-` produces a 400 error.

**Symptom: the same parameters work in a direct call but are rejected in a batch.**
The Batches API does not accept `fallbacks`. Server-side fallbacks cannot be used for batch requests, so remove the parameter from them.

**Symptom: fallbacks are configured, yet the response has `stop_reason: "refusal"`.**
The fallback model is able to refuse too. A refusal on the final response tells you that every model in the chain declined, which here means both `claude-fable-5-2` and `claude-opus-4-8`. Inspect the structured refusal information in `stop_details`:

```python
if response.stop_reason == "refusal" and response.stop_details:
    print(f"Category: {response.stop_details.category}")
    print(f"Explanation: {response.stop_details.explanation}")
```